**Q: I'm looking at the reference agents in anthropics/commerce-agents. Is there an intent classifier up front that sends each request to a specialist agent?**

No. In both the shopping agent and the merchant agent, one model owns the whole conversation, and there is no router, classifier or hand-off. A turn is a call to `ShoppingAgent.stream_turn` or `MerchantAgent.stream_turn`, each defined in its runtime's `orchestrator.py`. During that turn the model reads the cached prompt and calls tools, with all the calls from a single round running concurrently. The turn finishes with text plus presentation calls. The runtimes live under `shopping-agent/runtime-messages-api/shopping_agent_runtime/` and `merchant-agent/runtime-messages-api/merchant_agent_runtime/`, which is where to read the loop.